**Am I right that the coding-agent example in the Anthropic Terraform provider repo shows MCP servers and a vault being used with an agent?**

You are right, and it includes three more pieces as well. The `coding-agent` example for Claude Managed Agents creates an agent with MCP servers, a vault, a skill, a memory store, and a custom tool. It is located at `examples/managed-agents/coding-agent/` in `anthropics/terraform-provider-anthropic`. Like the other examples in that repository, it is a complete configuration that you can copy and run. Before applying it, set up an API key or profile for the target workspace.